Getting all the Zoom Meeting SDK DLLs and the config.json file into a Visual Studio project's output directory is handled by a step that runs after the build:

```cmd
xcopy /Y /D "$(SolutionDir)SDK\$(PlatformTarget)\bin\*.*" "$(OutDir)"
xcopy /Y /D "$(ProjectDir)config.json" "$(OutDir)"
```

Each line uses the `/Y /D` switches. The Meeting SDK Windows reference, part of the partner-built Zoom plugin in Anthropic's knowledge-work-plugins repository, places these commands under Build Events, in Post-Build Event → Command Line.